To make Claude Opus 5 run a weather question through one specific tool instead of answering directly, identify that tool in the Messages API request. In this Python SDK call, `client` is an `anthropic.Anthropic()` instance and `tools` is a list containing a definition named `get_weather`:

```python
response = client.messages.create(
    model="claude-opus-5",
    max_tokens=1024,
    tools=tools,
    tool_choice={"type": "tool", "name": "get_weather"},
    messages=[{"role": "user", "content": "What's the weather like in San Francisco?"}],
)
print(response)
```

The argument that forces the call is `tool_choice`, given the type `tool` and the tool's name.